**Connecting Microsoft 365 with the Windows work account (Claude Desktop on 3P)**

Windows users in a third-party (3P) Claude Desktop deployment can usually skip the account picker and connect Microsoft 365 with the work account they already use in Windows. For this, the `microsoft365` entry in `managedMcpServers` needs a tenant GUID as its `tenantId`; the values `consumers`, `organizations` and `common` do not qualify. The sign-in broker key `microsoftAuthBroker` must also be something other than `disabled`. An administrator then changes `microsoftAuthDefaultAccount` (version 2.26454.0 onward) from its default of `disabled` to `enabled`.

```json
{"microsoftAuthBroker": "auto", "microsoftAuthDefaultAccount": "enabled"}
```